**When a background session misses the Bedrock service tier**

A Claude Code background session launched from a terminal can run on Amazon Bedrock without the service tier you exported in your current shell. What counts for these sessions is the shell that started the supervisor: if that shell didn't export the value, the background session doesn't receive it. Avoid the gap by storing the tier in your settings, as an `ANTHROPIC_BEDROCK_SERVICE_TIER` entry in the `env` block with the value `default`, `flex`, or `priority`.